Covering the whole Compliance API in testing, from the event feed to content retrieval, takes two organizations under one parent: a Claude Enterprise sandbox organization and a Claude Console organization linked to it. Activity Feed calls can then run with an Admin API key, while chat, file, project, and session calls use a Compliance Access Key. Test organizations get no separate enablement procedure and go through the one that production organizations use.